**I wanted to test my scheduled deployment right away instead of waiting for the cron time, but curl came back with a 405. What did I get wrong?**

Your request went out as a GET. According to the launch-your-agent skill's troubleshooting list, a 405 on a manual run of a Claude Managed Agents deployment means curl defaulted to GET, which is what a bodyless curl call does. The fix is an explicit `-X POST` with a `{}` body:

```bash
curl -X POST -d '{}' "$BASE/deployments/$DEPLOYMENT_ID/run?beta=true" "${H[@]}"
```

Here `BASE` is `https://api.anthropic.com/v1`, `DEPLOYMENT_ID` holds your deployment's id, and `H` is the array of request headers. A manual run creates a session immediately.